Condition 1 of the SIL Open Font License 1.1 forbids selling the Font Software by itself. Font Software means the files released under the license, and the ban reaches each individual component as well as the whole set. It holds equally for Original Versions, as the Copyright Holder(s) distributed them, and for Modified Versions, which are derivatives. The license is reproduced in THIRD_PARTY_NOTICES.md in Anthropic's anthropics/skills repository.